**Q: I read the benchmark notes from skill-creator's analyzer and there's not one suggestion for fixing my skill. I take it that's deliberate?**

Yes, it is deliberate. When analyzing benchmarks, the analyzer's instructions in the skill-creator plugin tell Claude not to suggest improvements to the skill, because that is for the improvement step, not benchmarking. Three other things are off limits as well. The notes should not make subjective quality judgments such as "the output was good/bad". They should not speculate about causes without evidence. They also should not repeat information that is already in the `run_summary` aggregates, the summary figures calculated before the analyzer reads benchmark.json.